**Decision guide: leaving idle compaction on or switching it off**

Idle compaction is a feature, described in the Claude changelog, that summarizes long conversations left unattended. Three questions settle whether it affects a given workflow and what to do about it.

*Where does the session run?* The changelog says idle compaction also runs in the VS Code extension and in Claude Desktop's Code tab. For the Code tab, it names sessions on your own machine and sessions over SSH. A developer who uses the Code tab to work over SSH is therefore covered, as is one working locally.

*How large is the conversation, and how long has it been idle?* The trigger is a conversation of 200K tokens or more left idle for about an hour. A conversation that has reached 250K tokens and is then left for a couple of hours meets both conditions. One of 50K tokens falls below the size threshold however long it waits.

*Which should the next message carry?* With idle compaction on, the conversation is summarized, and if the prompt cache has expired, your next message sends that summary instead of the whole conversation. If that suits you, leave the feature on. If you do not want idle conversations summarized, set `idleCompaction` to `false` in `settings.json`, which turns idle compaction off.